It is Friday evening, and Amara, the technical co-founder of a small startup, needs to make her new lead engineer an admin of their production Workspace. She has a terminal open and doesn't want to write a program for a single change.

One curl command to the Claude API's Create Workspace Member endpoint, a beta organization endpoint, covers it. She sets `WORKSPACE_ID` and `ANTHROPIC_API_KEY` in her shell and runs:

```bash
curl https://api.anthropic.com/v1/organizations/workspaces/$WORKSPACE_ID/members \
    -H 'Content-Type: application/json' \
    -H 'anthropic-version: 2026-10-21' \
    -H "Authorization: Bearer $ANTHROPIC_API_KEY" \
    -d '{
          "user_id": "user_01WxYzAbCdEfGhJkMnPqRsTu",
          "workspace_role": "workspace_admin"
        }'
```

The key is passed as a Bearer token in the `Authorization` header. Amara replaces the sample `user_id` with her engineer's ID and keeps `"workspace_admin"` as the role. The `anthropic-version` header is optional.